**Q: Should my Claude agent hold off on committing its change until the advisor has signed off? Saving unreviewed work feels backwards.**

Anthropic's suggested timing prompt asks for the opposite order: save first, then consult. With the advisor tool (beta), an executor model calls a stronger advisor model mid-generation. On difficult coding and agent tasks, a final call is valuable once file writes and test outputs are already in the transcript for the advisor to read. Before that call, the prompt tells the executor to make its deliverable durable: "write the file, save the result, commit the change." The reason is practical. An advisor call takes time, and the session could end while it runs. Work that was saved persists through that, and work that was never written is lost.